Fatima administers an LLM gateway with a tight cap on how big an incoming request can be. Developers on a large monorepo have started seeing `Request too large` in Claude Code sessions that use auto mode, and they have been trimming their prompts to get by.

The gateway's request size limits are what she should check. Auto mode's server-side checks, the classifier review that Claude Code asks the server for, add a `safeguards` field to requests. Requests that carry `safeguards` can be up to about 1 MB larger. The same advice applies to other size errors that developers behind the gateway see, not only to `Request too large`. Stripping the field is no fix, because the gateway must pass `safeguards` through unchanged for the checks to work. After changing a limit, Fatima restarts Claude Code and tests again.